**Which `boto3` arguments request a token for the Claude API?**

Three arguments describe the token that a Python workload asks AWS STS to issue for Claude API Workload Identity Federation. `Audience` is a list holding `https://api.anthropic.com`, `SigningAlgorithm` is `RS256`, and `DurationSeconds` is `300`. The STS client is created with `region_name="us-east-1"`, and the token provider returns `resp["WebIdentityToken"]`. The method that takes these arguments is `get_web_identity_token`:

```python
import boto3

sts = boto3.client("sts", region_name="us-east-1")
resp = sts.get_web_identity_token(
    Audience=["https://api.anthropic.com"],
    SigningAlgorithm="RS256",
    DurationSeconds=300,
)
token = resp["WebIdentityToken"]
```